# Migrating a Claude Code mod to version 2.1.333

A mod is a Claude Code extension that hooks events and makes calls on the `$` object. Work through these steps for version 2.1.333, released November 30, 2026.

1. **Update anything that matches `/compact` output.** Output reaches `session.append` by a named door. The release moved what `/compact` prints to door `compaction`. This was a breaking change: a mod that matches `/compact`'s output on door `command` breaks, so match on `compaction` instead.

2. **Review `prompt.attachment` hooks.** Such a hook can rewrite an attachment or leave it out. After this release, a resume reuses that decision without asking the hook again. There are two exceptions: a new mod hooks it, or this call is made:

   ```js
   $.ui.invalidate('prompt.attachment')
   ```

3. **Revisit code that holds a sign-in handle.** The release improved `$.session.authorize()` so that a handle for a saved claude.ai sign-in keeps working after the sign-in refreshes.

4. **Run the validator.**

   ```bash
   claude plugin validate
   ```

   Its output improved in two ways. It lists the names that a mod spells at its `$.command.register`, `$.tool.register` and `$.agent.register` calls, which you can compare with the commands, tools and agents you meant to register. It also lists mods whose `ui.key` hook may take Enter in the prompt box, so check whether yours appears there by intention.